**A pairing session: the first `ant` run against Google Cloud**

Priya wanted to call Claude Models on Google Cloud (Anthropic managed), the Anthropic-operated Claude API reached through a Google Cloud project, from Anthropic's `ant` command-line tool. Marco sat with her.

"My shell already exports `GOOGLE_CLOUD_PROJECT`," she said. "Isn't that enough?"

"Not for choosing the platform. It's the second place the project ID is read from, behind `ANTHROPIC_GOOGLE_CLOUD_PROJECT`. Alone, it won't switch `ant` over. The switch happens when you give the project, the workspace ID or the location through the platform's own variables or flags."

"So I export the two `ANTHROPIC_GOOGLE_CLOUD_` variables for project and workspace ID?"

"Yes, or you pass `--google-cloud-project` and `--google-cloud-workspace-id`. Which version of `ant` do you have?"

"1.37."

"Upgrade before anything else. Releases before 1.39.0 ignore these settings, and your requests could end up at the Claude API. You want the latest, 1.43.0 or later. `ant apply` has its own version requirement if you ever use it."

She upgraded and began typing `ant auth login`.

"That command doesn't apply here," Marco said. "Sign in with `gcloud auth application-default login`, then run `ant auth status`. The active credential should read `Google Cloud`."

It didn't. Marco asked her to look for `ANTHROPIC_API_KEY`, `ANTHROPIC_AUTH_TOKEN` and `ANTHROPIC_PROFILE` in her environment, since any one of them outranks the Google Cloud settings, as do Anthropic's Workload Identity Federation variables. "The flags `--profile`, `--api-key-stdin` and `--auth-token-stdin` win in the same way, so check your aliases too."

She found an old `ANTHROPIC_API_KEY`, unset it, and ran `ant auth status` again. This time it named `Google Cloud`.